**Only a type and a field path: where the message went**

An error entry in a replay report that lists a type and a field path but no message has been reduced on purpose. Validation messages from the Claude API sometimes repeat request values, which in a replay come from captured user conversations. The full wording was printed to the terminal during the run. This reduction applies in `drop_block_probe.py --json`, the preserved-thinking probe's saved output, to every error except the conversation check's own 400s.